**What does the output look like when the Cookbook's nutrition label example runs? I'd like to see it before I try my own image.**

The Claude Cookbook's "Using vision with tools" recipe, a Python example whose code sets the model to `claude-opus-5-5`, shows this result for its sample label image:

```
=======Claude Wants To Call The print_nutrition_info Tool=======
{'calories': 200, 'total_fat': 15, 'cholesterol': 30, 'total_carbs': 30, 'protein': 5}
```

The first line is a header the code prints with the tool's name. The second is the `input` of Claude's call to the custom `print_nutrition_info` tool, printed as is with no further processing. Read against the tool's schema, that is 200 calories, 15 grams of total fat, 30 milligrams of cholesterol, 30 grams of total carbohydrates and 5 grams of protein per serving.